Because a registered patent agent's privilege reaches only patent prosecution before the USPTO, a triage memo the agent prepares on a trademark, copyright, open source, trade secret or contract dispute, or any other matter outside USPTO practice, falls outside it. That is the reasoning of `/ip-legal:cease-desist`, a skill in Anthropic's claude-for-legal ip-legal plugin. In such cases it labels the memo "CONFIDENTIAL — NOT PRIVILEGED" and tells the agent to store it with care, let counsel decide the marking and avoid passing it on as privileged.